**I keep seeing "CEAVOP" in the sox-testing templates. What does it stand for?**

CEAVOP is the mnemonic that the sox-testing skill, in the Finance & Accounting plugin of Anthropic's anthropics/knowledge-work-plugins repository, uses for the assertions tied to a control. The six letters are:

- **C**ompleteness: all transactions are recorded.
- **E**xistence/Occurrence: transactions actually occurred.
- **A**ccuracy: amounts are correctly recorded.
- **V**aluation: assets and liabilities are properly valued.
- **O**bligations/Rights: the entity has rights to its assets and obligations for its liabilities.
- **P**resentation/Disclosure: items are properly classified and disclosed.

The mnemonic appears in the Assertion column of the skill's control matrix and again in the "Relevant Assertion(s)" field of its testing workpaper.